**Turning existing material into brand guidelines**

Clear, enforceable guidelines for how a brand sounds can be drawn from what a company has already produced: its documents, its marketing materials, and its conversations. In Anthropic's Cowork, analyzing that material and distilling the company's voice from it is the job of a plugin made by Tribe AI, called Brand voice.